**Several error explanations say "the request uses async tools." What exactly puts a request in that category?**

A Claude Messages API request uses async tools if it has any one of three things:

- the wait tool, whose name is always `wait`
- a running result, meaning a `tool_result` with `status: "running"`
- a late result, meaning a `tool_result` that follows an earlier result of the same call

One is sufficient. A request that has the wait tool counts even when `messages` hold no running or late result. The definition matters for errors such as `does not support async tools`, which the API returns when a request uses async tools and its model doesn't support them.